**The PHP sample I copied has `Model::CLAUDE_OPUS_5_6` hardcoded. Before this ships, what should I weigh when deciding whether to keep it?**

Weigh capability and cost. Those are the two dimensions on which the Claude Platform Models overview compares Claude models, so it's the place to check whether the quickstart's choice suits your workload and your budget.

In the Claude PHP SDK, the model is the `model` argument of the Messages API call:

```php
$message = $client->messages->create(
    model: Model::CLAUDE_OPUS_5_6,
    maxTokens: 1000,
    messages: [
        ['role' => 'user', 'content' => 'Summarize the rules of chess.'],
    ],
);
```

Here `$client` is an `Anthropic\Client` and `Model` is `Anthropic\Messages\Model`. After comparing what each model can do against what it costs, set that argument to the model you picked.